**I figured passing `null` for `prefix_mismatch_behavior` switches the check off. Correct?**

That's a misreading. A `null` value for `thinking.block_binding.prefix_mismatch_behavior`, a setting added by the beta header `thinking-binding-controls-2026-08-01`, acts like leaving it unset. The prefix check on returned thinking blocks still runs, and the result of a failure depends on the model that receives the request.

Claude Fable 5.2, Claude Mythos 5.2, Claude Mythos 5.1, Claude Opus 5.6, and Claude Sonnet 5.6 return a 400 error. Claude Fable 5.1, Claude Opus 5.5, Claude Sonnet 5.5, and Claude Haiku 5.5 return either a 400 error or no error. The Message Batches API is an exception: batch items that leave the setting unset get no error, and the API can drop the failing blocks.